In a Claude Code plugin migrated from a project's `.claude/` directory, the `commands`, `agents`, and `skills` directories should end up beside `.claude-plugin`, directly in the plugin's own folder. A project might have only some of the three, and the missing ones are simply skipped. Working in the project root, which contains `.claude/`, you get this layout by running `cp -r .claude/commands my-plugin/`, `cp -r .claude/agents my-plugin/`, and `cp -r .claude/skills my-plugin/` as needed. Check the result with:

```bash
ls -a my-plugin
```